**How an AWS user reaches the Claude Console**

Getting into the Claude Console as a Claude Platform on AWS user starts on the AWS side, because access is federated through AWS IAM. On the AWS Console's Claude Platform on AWS page, you pick **Developer** or **Admin** and press **Sign in**. A JWT issued by the AWS Console accompanies a redirect to `platform.claude.com`, and your Claude Console user is created just-in-time the first time you do this. Beforehand, you must have assumed an IAM role holding `aws-external-anthropic:AssumeConsole`.